Something in a street-food festival guide's release script is being rejected, and the developer can't tell whether the fault lies in what was sent or in what came back. She was about to set up a traffic-inspecting proxy.

The `ant` CLI, the command-line tool for the Claude API, can show the exchange itself. Its `--debug` flag prints the full HTTP request and response to stderr, so she can redirect that stream to a file:

```bash
ant models retrieve --model-id claude-opus-5-6 --debug --format-error yaml 2> trace.log
```

Error responses have their own pair of output flags. `--format-error` works like `--format`, which picks an output format such as `json` or `yaml`, and `--transform-error` works like `--transform`, which filters or reshapes with a GJSON path. The difference is that these two apply to error responses.